**Q: Okay, my custom skill uploaded fine and I have its ID. Could someone show me one complete Python request for checking that it works? I keep finding fragments.**

Here is the full request that the Claude Cookbook custom Skills tutorial (published October 15, 2025) uses for testing, written for the Anthropic Python SDK:

```python
response = client.beta.messages.create(
    model="claude-sonnet-5-5",
    max_tokens=4096,
    container={"skills": [{"type": "custom", "skill_id": skill_id, "version": "latest"}]},
    tools=[{"type": "code_execution_20250825", "name": "code_execution"}],
    messages=[{"role": "user", "content": test_prompt}],
    betas=[
        "code-execution-2025-08-25",
        "files-api-2025-04-14",
        "skills-2025-10-02",
    ],
)
```

Set `skill_id` to the `id` returned by `client.skills.create`, and set `test_prompt` to a task that the skill covers. The `container` parameter attaches the latest version of the skill, `tools` adds the code execution tool, and `betas` lists three beta features. The model is `claude-sonnet-5-5`, with `max_tokens` set to 4096.